**`Foundry User` and `Cognitive Services User` roles for Claude Code**

`Foundry User` and `Cognitive Services User` are the Azure RBAC (role-based access control) roles for an identity that runs Claude Code on Microsoft Foundry. Assign either one on your Foundry resource if you authenticate with Microsoft Entra ID or with a bearer token that Entra ID issued. `Foundry User` was previously named `Azure AI User`, and you might still see it under that name. When neither role meets your needs, Microsoft's Foundry RBAC documentation covers custom roles.